# Decision guide: changing something mid-conversation without losing the Claude prompt cache

The Claude API caches by prefix: the prompt renders as `tools`, `system`, `messages`, and a change invalidates whatever follows it. The safe way to alter a running conversation is usually to append to `messages`.

| What needs to change | Avoid | Choose |
|---|---|---|
| Date, user name or other context | Interpolating it into top-level `system` | A later message |
| Operating mode | Swapping the tool set | Message content, or a tool that records the transition |
| Effort | Changing top-level `effort` | A per-message effort change (beta) |
| Model | Switching mid-conversation | Staying on one model |

**Context.** Values placed in the system prompt precede the whole history and invalidate it when they change. Where mid-conversation system messages are supported, append `{"role": "system", "content": "..."}`; otherwise, as on Claude Sonnet 5, write the text into a user message. Something added at turn 5 leaves the earlier turns cached.

**Mode.** Any addition, removal or reordering of tools alters position 0 and costs the entire cache. Sorting tools by name prevents accidental reordering.

**Effort.** With the beta `mid-conversation-output-config-2026-07-01`, a `role: "system"` message holding `content: []` and `output_config: {effort: ...}` sets effort for later turns and spares the messages cache, which a top-level change would invalidate. Supported models are Claude Opus 5, 5.5 and 5.6, Claude Fable 5.1 and 5.2, Claude Mythos 5.1 and 5.2, Claude Sonnet 5.5 and 5.6, and Claude Haiku 5.5 with thinking on; confirm platform support as well.

**Model.** Each cache belongs to one model, so a switch invalidates the full cache regardless of where the `cache_control` markers are.